`DIR/{Q}.partial.prev.md` is a file that appears in a `/math-proof:siege` run directory (`DIR`) when the worker for query `{Q}` has been cut off twice, once in the original wave and once in the re-run. The query then stays "partial". Of the two unfinished files, the bookkeeping script of this math-proof plugin skill keeps the longer as `DIR/{Q}.partial.md` and stores the other beside it under the `.partial.prev.md` name.